**Do I have to request access to web search before using it with the Claude API?**

*I'm about to add the web search tool to our app. Is there an opt-in step somewhere, and can our admin control what it touches?*

There is no opt-in step. The web search tool, which lets Claude look up real-time web content and cite it, is enabled for your organization unless an administrator has turned it off. That switch is in the Claude Console at platform.claude.com/settings/capabilities. From the same place, an administrator can also restrict which domains web search is allowed to search. So if nobody in your organization has changed that setting, you can add the tool to a Messages API request and use it.